**`region:` and `base_url:` on Bedrock upstreams**

`region:` assigns an Amazon Bedrock upstream to one region in the Claude apps gateway, so routing across regions means one upstream per region in `gateway.yaml`. Non-US and AWS GovCloud (US) regions also call for a `models:` block, which holds per-upstream model IDs. `base_url:` points an upstream at a VPC endpoint or FIPS endpoint URL.

```yaml
upstreams:
  - name: bedrock-east
    provider: bedrock
    region: us-east-1
    auth: {}
  - name: bedrock-west
    provider: bedrock
    region: us-west-2
    auth: {}
```